**Decision Guide: What to Do After a wage-hour-qa Answer**

In Anthropic's claude-for-legal GitHub repository, the employment-legal plugin's wage-hour-qa skill has Claude answer wage-and-hour questions and then offer a next-steps decision tree, a list of possible follow-up actions. This guide covers three situations a reader of such an answer may face.

**The answer flags a close call on classification.** The decision belongs to a human. For borderline cases the skill confines Claude to stating the rule and flagging that the question is close, and it does not settle the classification. Its sample flag reads: "The duties test is borderline — this role could go either way. Recommend classifying as non-exempt to be safe, or getting a formal opinion." Even with a recommendation attached, a person still makes the call.

**The tree's options differ from the standard list.** That is expected. The default branches number five: draft the relevant document, escalate, get more facts, watch and wait, and something else. Claude is told to use them as a starting point without being locked in, and to tailor the options to the answer it has just produced.

**The answer was received some time ago.** Ask the question again. Tracking changes to an answer is outside what the skill does, so an answer goes stale if a threshold indexes or the law shifts. This matters to a lawyer who chose "watch and wait": the skill does not follow changes in the rule during the wait, and the current rule comes only from asking again.